# Security Briefing: MCP Servers Running Locally over Streamable HTTP

**Subject.** This briefing collects security recommendations from the MCP server best practices reference that ships with the mcp-builder skill in `anthropics/skills`. Streamable HTTP is an MCP transport with bidirectional communication over HTTP that supports multiple simultaneous clients.

**Network exposure.** Three recommendations apply specifically to streamable HTTP servers running locally. The server should have DNS rebinding protection enabled. It should validate the `Origin` header on all incoming connections. It should bind to `127.0.0.1` rather than `0.0.0.0`.

**Failures.** The reference's security guidance on error handling separates what a client sees from what the server records. Internal errors are not exposed to clients, and security-relevant errors are logged on the server side. The messages that clients do receive should be helpful but not revealing. After an error, the server cleans up its resources.

**Annotations.** Servers are advised to provide tool annotations, boolean values that help clients understand a tool's behavior. The four listed are `readOnlyHint` (default false), `destructiveHint` (default true), `idempotentHint` (default false) and `openWorldHint` (default true). The reference warns that these are hints and not security guarantees, and that a client should not make security-critical decisions based solely on them.

**Verification.** Security testing is one of five areas that the reference lists for comprehensive testing, and it validates auth, input sanitization and rate limiting. The other four are functional testing (valid and invalid inputs), integration testing (external systems), performance testing (load and timeouts) and error handling (proper reporting and cleanup).